**Q: Our firm has its own palette. I believe the cell shading in Anthropic's datapack-builder skill is optional and can be swapped out. True?**

True. In the datapack-builder skill of Anthropic's Investment Banking plugin, fill colors are optional, the default is white or no fill, and users can override the scheme with custom brand colors. When a user asks for colors or professional formatting, the standard scheme is:

- Section headers: dark blue (RGB 68,114,196) with white text
- Sub-headers and column headers: light blue (RGB 217,225,242) with black text
- Input cells: light green/cream (RGB 226,239,218) with blue text
- Calculated cells: white with black text

The skill's font colors for inputs, formulas and sheet links are a separate layer and are mandatory.